A seller who wants help across the entire working day, from call preparation, summaries and follow-ups to account research, deal work, pipeline review and the forecast, is the audience for one of Anthropic's open-source plugins. Cowork, the agentic desktop application from Anthropic, is its primary home, and Claude Code can run it too. That plugin is the Sales plugin, published in the anthropics/knowledge-work-plugins repository on GitHub.